**Making an MCP era mismatch on stdio fail predictably**

A legacy Model Context Protocol (MCP) server, one on revision `2025-11-25` or earlier that expects an `initialize` handshake, can react to a modern request with an implementation-defined error, with silence, or by processing it under legacy semantics. A modern client (revision `2026-07-28` or later) needs to fail deterministically instead and give the user an error they can act on. Over stdio, the recommended way, at SHOULD level, is to open with one specific request: `server/discover`.